Up to 1 hour can pass between disabling your encryption key, or removing Anthropic's access to it, and the change applying in Claude. In-flight requests might get through during that time, and requests fail once it ends. For a disabled key, Anthropic loses the ability to decrypt the protected data within about an hour. The resulting state of a customer-managed encryption key (CMEK), a key held in your key management service, is named Unavailable.